**Which Claude Code sessions see a managed policy**

Managed settings are the Claude Code settings an organization enforces above user, project, and local values, apart from a few security-sensitive exceptions where a stricter lower-level value still counts. They arrive either as server-managed settings, which Claude Code fetches from the claude.ai admin console or a self-hosted gateway, or as endpoint-managed settings, which live on the device as an MDM or OS-level policy or a `managed-settings.json` file. Where a session runs decides which of these it can read.

On a developer's own machine, coverage is complete. The terminal, the VS Code and JetBrains extensions, the Code tab of the desktop app, and Agent SDK sessions all read every managed source. An Agent SDK application can use `settingSources` to leave out the user, project, and local files, but managed settings load regardless.

Cloud sessions are narrower. In an Anthropic-hosted environment, the session reads neither the device's MDM profile nor its managed file, which leaves server-managed settings as the only route for policy. A self-hosted environment adds one more source: the managed settings file inside the runner image. By default that file counts only when server-managed settings deliver no policy key, except for the keys Claude Code reads from every admin source. An opt-in exists for applying both.

Claude Tag is the exception among cloud sessions. Its sessions run in cloud environments, yet server-managed settings are not delivered to them. When the environment is self-hosted, they do still read the managed settings file in the runner image. Configuration for Claude Tag itself belongs in the Claude Tag admin settings.